Comparing a Slack channel's settings before and after a Bundle is attached shows no difference, and the same holds for a workspace or for a detach. Nothing of the Bundle's instructions appears there either, even when a developer reads what applies in the channel. To see that text in the beta Claude Tag API (Claude Enterprise organizations only), the place to look is the Bundle object, `beta_claude_tag_bundle`, rather than the channel's or workspace's settings.